**Getting a ready-made skill skeleton**

A freshly initialized Claude skill arrives with a directory at the chosen path, a SKILL.md template holding proper frontmatter and TODO placeholders, and three resource folders: `scripts/`, `references/`, and `assets/`. Each folder contains example files that the author is free to customize or delete. All of this is produced by a single script belonging to the skill-creator skill in the financial-analysis plugin of `anthropics/financial-services`, namely `init_skill.py`:

```bash
scripts/init_skill.py <skill-name> --path <output-directory>
```